**`releaseChannel` and `quickEntryDefaultShortcut` in Claude Desktop**

`releaseChannel` and `quickEntryDefaultShortcut` are managed configuration keys that first shipped in Claude Desktop v3.1623.0 (2026-10-20). `releaseChannel` is an enum for the release channel, with the values `stable` and `staggered`. `quickEntryDefaultShortcut` is a string holding the default Quick Entry shortcut. Those are the MDM (device management) names for plist or registry deployment. In JSON, used for local-file or bootstrap remote configuration, the two keys sit under different parent objects:

```json
{
  "autoUpdate": {
    "releaseChannel": "<stable|staggered>"
  },
  "workspace": {
    "quickEntryDefaultShortcut": "<string>"
  }
}
```